**`create(&params)` with `let mut params` in a compacting conversation (Rust)**

`client.beta().messages().create(&params)` borrows the request parameters, leaving them available for the next turn. In a conversation that uses the compaction beta, the Claude API Rust SDK pattern pairs this borrow with a mutable binding, so the reply can be appended afterwards:

```rust
let mut params = MessageCreateParams::new("claude-opus-5-6", [BetaMessageParam::user("Hello")], 16000)
    .add_beta("compact-2026-01-12")
    .context_management(BetaContextManagementConfig::new().add_edit(BetaCompact20260112Edit::new()));
let message = client.beta().messages().create(&params).await?;
params = params.add_message(message);
```

The types are from `anthropic::types::beta::messages`. Appending `message` whole retains its compaction blocks, whereas `message.text()` leaves them out.